An engineering director comparing AI models for a financial product wants to see which criteria another company in the field weighed. Inscribe, which builds AI Risk Agents for banks and fintechs, evaluated AI technologies and chose Claude for its speed, accuracy, and privacy measures, according to Anthropic's case study. CTO Conor Burke named the reasons: "Claude stood out for its performance, low latency, and ability to scale costs according to task complexity." He added that Claude's approach to data privacy "aligned with our need to protect sensitive financial information." These are Inscribe's stated reasons from its own evaluation, and the privacy point reflects the kind of data that Inscribe's agents handle.